A corporate treasurer holds a bond in the company's cash portfolio and has only its CUSIP on her statement. She wants its current risk figures, and she also wants to see how they would look if the bond traded at a different yield.

The `bond_price` tool on LSEG's LFA MCP Server, which the LSEG Financial Analytics Plugin connects to, handles both requests. It calculates bond pricing, valuation and analytics, and it accepts any of four identifiers: ISIN, RIC, CUSIP or AssetId, so her CUSIP is enough. The tool returns yield, duration, convexity, DV01 (the change in value for a one-basis-point move in yield) and accrued interest. For her second question, `bond_price` supports what-if scenarios through price or yield overrides: she supplies the hypothetical yield as an override for the calculation.